**Building an MCP prompt with several messages**

Some prompts need more than one message, for example a mix of user messages and assistant messages. A Python Model Context Protocol (MCP) server supports this because its prompt functions produce a list of messages, ready to go straight to Claude. A simple prompt puts a single message in that list. The return annotation that expresses this is `list[base.Message]`.

```python
) -> list[base.Message]:
```